**Worked example: talking a colleague through a Claude Pro purchase on iOS**

Dana uses the Claude app for iOS and wants the Claude Pro plan. She asks her colleague Ravi whether she can subscribe from the app she already has. Ravi tells her that she can: Claude Pro is available inside the iOS app, and the sign-up is completed there as an in-app purchase, meaning that she pays within the app.

Ravi first explains the route backward, so that Dana knows what each tap leads to. Payment comes last. The payment instructions follow a tap on "Get Pro plan," which is how she picks Claude Pro. "Get Pro plan" comes after "Upgrade," a button on the "Get more Claude" card, and that card is found in Settings.

Dana then goes through it forward on her device:

- She opens the Claude app and brings up the side menu.
- At the bottom left she sees her initials and taps them. Ravi notes that a gear or a photo can appear in that spot.
- Settings opens, and she taps "Upgrade" on the "Get more Claude" card.
- She taps "Get Pro plan."
- She follows the payment instructions until the in-app purchase is complete.

After the fourth tap Dana asks whether she is done. Ravi answers that choosing the plan is the next-to-last step, and that following the payment instructions is what completes her Claude Pro sign-up.